Giulia's LLM gateway, which forwards Claude Code's requests to the provider, lists models under in-house names that differ from Claude Code's defaults. She also wants background work sent to a different model from the one developers chat with. To tidy up, she plans to delete the standard model IDs from the routing table.

Two environment variables set the names that Claude Code requests. `ANTHROPIC_MODEL` covers the main session, and `ANTHROPIC_DEFAULT_HAIKU_MODEL` covers background traffic. They fit both of her situations: names that don't match the defaults, and background functionality routed to another model.

The deletion is the mistake. Some background sub-calls request a built-in ID regardless of the override, so the gateway should route both her override names and the built-in model IDs that Claude Code requests when no override is set.